A logistics software vendor serves three customers with different cloud setups. One calls Anthropic directly, another builds on AWS, and the third runs on Google Cloud. The vendor's new feature produces a weekly shipment report and reworks it until it meets a written quality bar. The engineers need to know where that self-checking behavior is offered.

Outcomes in Claude Managed Agents fit the job. The developer states what the finished report looks like and provides a rubric, and a grader evaluates each attempt and returns feedback to the agent.

Three platforms offer outcomes: the Claude API, Claude Platform on AWS, and Claude Models on Google Cloud (Anthropic managed). The status is beta on all three, and the required beta header is `managed-agents-2026-04-01`. For the Google Cloud customer, the supported offering is specifically the Anthropic managed one.